**What an application needs to run Claude's tool request**

Carrying out a tool call takes three pieces of information: which tool Claude wants, what arguments to pass, and an identifier for labeling the result. In the Claude Cookbook recipe "Using a calculator tool with Claude", published April 3, 2024, those were `calculator`, `{'expression': '15910385 / 193053'}` and `toolu_01BfnN4LKp7oPRgmRzWeYdBG`. With the Anthropic Python SDK they are read as attributes:

```python
tool_use.name   # 'calculator'
tool_use.input  # {'expression': '15910385 / 193053'}
tool_use.id     # 'toolu_01BfnN4LKp7oPRgmRzWeYdBG'
```

All three arrive in one content block of the Claude API response, the block with `type='tool_use'`.